Wen builds dashboards for a retail chain and works almost entirely inside VS Code. One morning the coding assistant refuses to start because his company login has run out, and he wants back in without filing a ticket.

His company manages Claude Code through the Enterprise Admin Console, where an organization sign-in lasts up to about a month. He can renew an ended sign-in himself. In VS Code, he clicks **Sign in again** in the Claude Code chat tab and selects his organization.

If VS Code doesn't show **Sign in again**, he uses the terminal, which is also the normal route for terminal users:

```bash
claude auth login
```

He then selects the organization. Picking his own account there would be a different step: the company's console settings would no longer apply to Claude Code on that computer.